When writing a judge prompt that compares a new variant of a Claude API application with an existing one, leave out any marker of where each response came from. Words such as "baseline", "reference" and "human" should not identify a response to the grading model, which may defer to them. Keeping these tags hidden is the defence against label deference in an LLM judge.